**`HKLM` policy and Windows start-up (Claude Code 2.1.331)**

An `HKLM` policy, meaning managed settings stored in the Windows registry, outranks `managed-settings.json` in Claude Code. Version 2.1.331, released November 23, 2026, changed how Claude Code starts on Windows when such registry settings exist. The release advised checking them before upgrading, for two reasons: the `HKLM` policy takes precedence over the file, and a broken value can stop Claude Code from starting.